The `anthropic_skill` resource of the Anthropic Terraform provider supports import through the `terraform import` command. The command takes the resource address followed by the ID of the existing Claude skill. In the documented form below, `example_skill` is the resource's name in the configuration and `<skill_id>` stands for the skill's ID.

```shell
terraform import anthropic_skill.example_skill '<skill_id>'
```